**Q: My Anthropic profile works in Claude Code normally. I add `--bare` and it's ignored. Bug?**

No, that is the expected behavior. There are three places where Claude Code reads neither Anthropic profiles (named credential configuration files) nor Workload Identity Federation variables: bare mode, which you enter by passing `--bare`; Claude Desktop; and cloud sessions. In any of the three, `ANTHROPIC_PROFILE` and the federation pair `ANTHROPIC_FEDERATION_RULE_ID` and `ANTHROPIC_ORGANIZATION_ID` go unread. A bare-mode script can authenticate with `ANTHROPIC_API_KEY` or an `apiKeyHelper`, and cloud sessions always run on your subscription credentials.